**Two tool result blocks that can produce a 404 on a thread**

Two kinds of block can make a continue request (a follow-up turn carrying only new messages) on a Claude message thread return a 404 error. One is a `tool_result` block whose `status` is `"running"`. The other is any later block for a call that was reported that way. Message threads are in beta, and both cases come from their partial support for async tools.